**Q: This one's driving me a bit mad. My health check says the Zoom Scribe keys are set, everything looks green, and yet every single transcription call fails. How is that possible?**

Look at the actual values that your app loaded. The Scribe runbook in the partner-built Zoom plugin for Claude warns about placeholder credential values such as `${ZOOM_API_KEY}` and `${ZOOM_API_SECRET}`. In the runbook's words, they "can make a naive health check look configured while every real call still fails." Its advice is to reject such values when you confirm credentials, so the check should treat a literal `${ZOOM_API_KEY}` or `${ZOOM_API_SECRET}` as not configured.